**Q: I want to build a login timeline from the Claude Compliance API. Some people use single sign-on and others use Google. What should I pull?**

Filter `GET /v1/compliance/activities` with `activity_types[]`. For SSO (single sign-on), use `sso_login_initiated`, `sso_login_succeeded`, `sso_login_failed`, and `sso_second_factor_magic_link` for use of the second-factor magic link. Google, Apple and Microsoft sign-ins appear as `social_login_succeeded`. On the way out, `user_logged_out` covers signing out of one session or all of them, and `session_revoked` covers a user revoking a particular session.

Some sign-in and sign-out activities apply to several organizations and are copied to each one. A key restricted to one organization sees its copies, while a parent organization key never returns them.